**My research agent's list cost is higher than the token math I did. Where's the rest coming from?**

Probably from searches and the clock. A Claude Managed Agents (beta) session's list cost is the running total of its consumption at public list rates, and it is what a session budget is compared against. It has three parts. Model tokens are priced at the list price of whichever model served them. Web searches cost $10 USD per 1,000 searches. Session running time costs $0.08 USD per hour. For a research agent that makes 200 web searches over five hours of running time, that is $2.00 for searches plus $0.40 for time, so $2.40 counts toward the budget before any tokens are added.